**Budgeting for refusals on Claude Haiku 5.5**

*If Haiku 5.5 declines and I resend to a bigger model, does fallback credit soften the cost like it does elsewhere?*

Claude Haiku 5.5 has no fallback credit, so it doesn't. A retry on another model after a Haiku 5.5 refusal pays the full price of writing that model's cache.

Server-side fallback, where the Claude API retries for you through the `fallbacks` field, is also unavailable, because Haiku 5.5 has no permitted fallback models. The two forms of the field behave differently:

- `fallbacks: "default"`: a declined request simply stays declined.
- A `fallbacks` list: the request returns a 400 error.

You can still get an answer elsewhere by writing your own retry without a credit token, which may go to any model.